A finance partner asked for Claude skill usage for all of May 2026, ended the range on the 31st, and found the last day missing. In the Claude API's beta Get Skill Usage endpoint (Claude Enterprise plan, `read:analytics` scope), `ending_date` is exclusive, so May ends at 1 June:

```
GET /v1/organizations/analytics/skills?starting_date=2026-05-01&ending_date=2026-06-01
```

`ending_date` is a UTC date in YYYY-MM-DD format and is valid only together with `starting_date`, the inclusive start of the range. It can be at most 366 days after `starting_date` and at most today. When it is omitted, it defaults to today. That default is resolved once, when the first page is served, and reused for the rest of the pagination sequence, so an export that runs past midnight UTC keeps the same end date on every page.